On the lead engineer's laptop, a quiz generator for driving-test students runs without trouble. A designer who wants to preview the quizzes runs the same code under her own Azure account and gets `403 Forbidden` from Claude in Microsoft Foundry. She retries several times with no change.

A `403 Forbidden` response from Claude in Microsoft Foundry can mean that the Azure account lacks the necessary permissions. Azure grants these through role-based access control (RBAC), in which roles are assigned to accounts. The fix is to make sure her account has an appropriate RBAC role for the Foundry resource, for example **Foundry User** or **Cognitive Services User**. This differs from `401 Unauthorized`, where the checks are whether the API key is correct or the Microsoft Entra ID token is still valid.